Hoping to shrink the list of software he maintains, a school district's IT manager switches Claude Desktop to the connection software that ships inside the app. He then drafts a plan to uninstall the secure shell tools from staff laptops.

He should cancel the uninstall. Setting `sshTransport` to `builtin` (Claude Desktop 1.52386.0 or later) makes the app's built-in SSH client open the connection for SSH remote sessions, but it doesn't take over every job. Claude Desktop still runs the device's OpenSSH tools for three tasks: evaluating the user's SSH configuration, looking up host keys (the keys that identify servers), and running the session's terminal. Each device therefore continues to need the OpenSSH client, meaning `ssh` and `ssh-keygen`, even when `builtin` is the chosen value.